An indie game studio generates patch notes with the Claude API from a GitHub Actions job. The developer has set everything up in the Claude Console for short-lived credentials, yet the job never receives an identity token from GitHub. The workflow file has no permissions block.

This setup is Workload Identity Federation (WIF), where the workflow exchanges a GitHub-signed identity token for a short-lived Anthropic access token. GitHub hands that identity token only to jobs that explicitly ask for it, and the way to ask is the `id-token: write` permission:

```yaml
permissions:
  id-token: write
  contents: read
```

The block can sit at either of two levels: the workflow level or the job level. With the permission granted, the patch notes job can fetch its GitHub token and continue to the exchange.